**I'd rather not scroll through long replies. Can the Claude for Manufacturing breakdown skill just drop the diagnosis into a file instead?**

A file can accompany the reply but cannot replace it. The breakdown-diagnosis skill in Anthropic's Claude for Manufacturing plugin tells Claude to print every document it produces in full in the reply, because a document only on disk "has been neither seen nor checked." Saving a copy as Word or Excel as well is fine, though never as `.txt`. Records handed to another skill are treated differently: they are saved and summarised, never pasted as raw YAML. Expect one question too, since the skill has Claude ask for the name on an approval and never take it from the account.